The policy-monitor skill in the privacy-legal plugin of Anthropic's claude-for-legal repository instructs Claude to treat a missing sectoral notice as a standing gap. If a regime is in the regulatory footprint but has no notice configured, the gap is surfaced on every sweep, not as a one-time finding. The sweep output carries a coverage block in this form:

```
**Sectoral notice coverage:**
- [regime]: [configured notice path + last updated, or "NOT CONFIGURED — flag each sweep until resolved"]
```